Poll for Work and Acknowledge Work are endpoints in the Claude platform's beta Environments API that serve to orchestrate sessions with self-hosted sandbox environments. The pre-built environment worker provided in the SDKs and CLI calls them automatically. They are documented as a reference, and developers do not need to invoke them directly.

```
GET  /v1/environments/{environment_id}/work/poll
POST /v1/environments/{environment_id}/work/{work_id}/ack
```